**Decision guide: choosing schema shapes for an MCP tool**

Each `Tool` in the Model Context Protocol (MCP) 2026-07-28 schema has a required `inputSchema` for its arguments and an optional `outputSchema` for its structured output. The tool's needs determine the shape of each.

**The tool needs no input.** Keep `inputSchema` and make it an object schema that admits nothing. A `get_current_time` tool, described as "Returns the current server time", uses:

```json
"inputSchema": { "type": "object", "additionalProperties": false }
```

**The caller supplies one of two identifiers.** Define both properties at the root and let `oneOf` branches contain only `required`, because types placed inside a non-matching branch are not enforced. For a lookup by ID or by name:

```json
"inputSchema": {
  "type": "object",
  "properties": {
    "id": { "type": "string" },
    "name": { "type": "string" }
  },
  "oneOf": [{ "required": ["id"] }, { "required": ["name"] }]
}
```

**An argument's value should also appear as an HTTP header.** Add an `x-mcp-header` annotation to that property's schema. The mirroring applies to the Streamable HTTP transport, whose specification defines the validity and extraction rules.

**The tool returns structured data.** Add `outputSchema`, which defines what the `structuredContent` field of a `CallToolResult` contains. A weather tool can use an object with `temperature`, `conditions` and `humidity`.

**The structured data is a list.** No wrapper object is needed. `outputSchema` may be any valid JSON Schema 2020-12, so a `list_users` tool can declare `"type": "array"` at the root and describe each user in `items`. An array root is not permitted for `inputSchema`, which always has `"type": "object"`.